**Default of `type` in `$client->beta->sessions->resources->add()`**

`$client->beta->sessions->resources->add()` is the beta method in the Claude PHP SDK that adds a resource to a Managed Agents session. In the release for API version `2026-10-21`, its `type` argument has the default `'file'`, so a call is valid without it. Code that keeps the argument has to pass a string, since the method no longer takes an enum case there.